The credential on a Messages API request decides which Claude Platform workspace handles it: the request goes through whichever workspace that credential acts on. For a company offering Enterprise Frontier Safeguards (EFS) to its customers, this carries a risk. A request that goes through the wrong workspace can still succeed, only without EFS. How the workspace is chosen depends on the kind of credential, so set it correctly for each kind you use.